# How to Structure a Feature with the Zoom Video SDK React Native Wrapper

This procedure follows the architecture guide for the Zoom Video SDK React Native wrapper that ships in the Zoom plugin, a partner-built Claude plugin kept in Anthropic's knowledge-work-plugins GitHub repository.

**Before the steps.** The wrapper rests on a provider and context, with helper objects on top. SDK lifecycle bootstrapping belongs to `ZoomVideoSdkProvider`. The helpers, meaning the modules whose APIs your code calls, are exposed through `useZoom()` or the handler.

**The four steps, in the guide's order:**

1. **Resolve the helper from context.** `useZoom()` or the handler is where the helper modules are exposed.
2. **Call the helper API.** Treat the return code as a versioned contract, as the guide advises. If the helper is an advanced one, guard it behind a capability check where possible.
3. **Handle the event callback.** In this wrapper, event-driven state updates are powered by `useSdkEventListener` used with `EventType`. The guide recommends keeping event handling logic centralized.
4. **Update the UI or store.** This is the final step, and it comes after the event callback has been handled.

The sequence places event handling between the API call and the interface change, so code that follows the pattern updates its screen or store once the callback has been dealt with. The plugin's recommendations on return codes and capability checks concern the helpers, while its recommendation on centralization concerns the event logic.